Three competing suppliers raised prices in the same month, and a retailer's litigation counsel suspects they agreed to do it. To organize the emails and invoices, she can use the Sherman Act § 1 template (agreement in restraint of trade) from the claim-chart skill in Anthropic's claude-for-legal repository.

It lists five baseline elements. First is a contract, combination or conspiracy, which the template explains as concerted action between two or more independent economic actors. Second is an unreasonable restraint of trade, assessed through per se illegal categories or rule-of-reason analysis. The remaining three are an effect on interstate commerce, antitrust injury, and damages.

The first element tells her to look for evidence that the suppliers acted together and were independent of one another. Because the templates are a baseline and not the controlling law, she checks the applicable pattern jury instruction or statute before mapping.